"Check for updates" and "Sync" are the two buttons that trigger a manual SCIM sync, an on-demand rescan of member and group data from WorkOS, in a Claude Enterprise organization. "Check for updates" is under SCIM sync at Organization settings > Groups. "Sync" is in the User provisioning section at Organization settings > Organization and access. After either click, the admin selects whether to sync members, groups, or both.